**Baseline, Reported Result and Vision: Comparing the Figures in DXC's Claude Story**

Anthropic's customer story about DXC Technology, an operator of core insurance systems, contains three kinds of figures: industry baselines, results that DXC reports with Claude, and the hopes of Bill Pieroni, DXC's Global AI, Strategy & Growth Executive. The table separates them.

| Measure | Baseline | Reported with Claude | Pieroni's outlook |
|---|---|---|---|
| Human judgment needed to calculate pre-injury average weekly earnings | 70% | 20% | Eventually "gets whittled to nothing" |
| Time to embed a new regulatory rule | 12 to 18 months, historically, across the industry | Days | Not given as a figure |
| Autonomous decisions in insurance | About 1%, by his estimate | No result reported | 50% |

The first row concerns workers' compensation. Pre-injury average weekly earnings drive every weekly payment on a claim, which is why Pieroni called the figure "the number the whole claim rides on" and described it as highly regulated and unforgiving. Projects tend to run months late getting it right. He values the feedback behind the drop to 20%, saying, "Every decision and outcome becomes the signal for the next one."

In the second row, the gain comes with Claude ingesting complex legislation in seconds to minutes in DXC's use. Pieroni summed it up as "stuff that took months now is days." No model version is named for this result.

The third row is a goal. Pieroni defines an autonomous decision as one where "no one touches, no one thinks about it," and a move from about 1% to 50% would be a fifty-fold jump.